**No error, but the older model lacks the earlier reasoning**

A conversation handed from a newer model to an older one can return a normal response even though its earlier reasoning is gone. This happens when a router or fallback moves traffic from Claude Fable 5.2 to Claude Fable 5.1, and when Claude Mythos 5.1 receives history from Claude Mythos 5.2. Upgrading has no such loss: `claude-mythos-5-2` keeps what `claude-mythos-5-1` reasoned earlier. The content that the API drops on the way back is the 5.2 model's `thinking` blocks, which the 5.1 model can't read.